Reviewing a pull request against a fork of the email agent demo (anthropics/claude-agent-sdk-demos repository), Oskar finds two panels both called `widget`, saves with no error handling and no way to trace what an action did.

The best practices for the demo's UI State and Components System address all three. Component IDs, the keys under which React components are registered, should be descriptive and unique, like `task_board`. State operations should always be wrapped in try-catch. Debugging output should go through `context.log()`. In a TypeScript action or listener, the wrapping takes this form:

```typescript
try {
  await context.uiState.set(stateId, newState);
} catch (error) {
  // handle the failure; use context.log() for debugging
}
```

Oskar asks the author to rename both panels, guard the `context.uiState.get` calls the same way and add logging.